A photo-captioning service has several Kubernetes workloads in its `prod` namespace. The developer entered the first part of their shared identity name in the trust rule, expecting it to cover all of them, and none of their tokens matched.

The field involved is `subject_prefix` on a federation rule, the Workload Identity Federation resource that decides which JWTs may act as a service account for the Claude API. Despite its name, `subject_prefix` is an exact match by default. This value matches that one subject only:

```
system:serviceaccount:prod:worker
```

A trailing `*` turns it into a prefix match. To cover every subject that begins with the namespace portion, the developer writes:

```
system:serviceaccount:prod:*
```

The exact form suits a rule meant for a single workload, and the starred form suits a rule meant for the group.